Before recommending anything to her clients, freelance technology consultant Anika likes to see exactly what a plugin exposes. A florist she advises wants help from Claude with printed goods, so Anika checked which tools the printing plugin offers.

The VistaPrint plugin for Claude lists 16 tools on its marketplace page, claude.com/marketplace/plugins/vistaprint:

```
add_to_cart
configure_product
create_document
edit_document
get_document
get_price
list_projects
product_details
refine_product_selections
remove_asset_background
render_preview
request_product_selection
search_assets
search_products
search_templates
upload_asset
```

The names alone give Anika a way to sort them. Three begin with `search_` and refer to assets, products and templates. Three end in `_document`: `create_document`, `edit_document` and `get_document`. Besides `search_assets`, two more mention assets, namely `upload_asset` and `remove_asset_background`. For the florist's questions about cost and ordering, the names to note are `get_price` and `add_to_cart`.